# Review memo: what began to happen without an extra step

Prepared for administrators of third-party (3P) deployments of Claude Desktop. All four items date from v20.3155.1 (2026-12-24).

**Item 1: early start on remote hosts.** For new Code sessions over SSH and in WSL, typing in a trusted folder became enough for Claude Code to start. Nothing has to be sent. From that moment hooks and MCP servers can run there, and the host holds the credential for your model provider.

**Item 2: connector reads.** Read-only tools of Microsoft 365, and of some other known connectors including Slack and Linear, stopped asking in chats and tasks. *Control:* set a tool to `ask` in `toolPolicy`. The broader `mcpPersistentAlwaysAllowEnabled: false` restores asking for all of them, and saved approvals end with it.

**Item 3: pages in the built-in browser.** With `builtinBrowserDefaultDomainPolicy` at `block`, a page that you allow became able to pull scripts and images from other sites and to send those sites data. *Control:* put the hosts that you accept, together with your allowed sites, in `allowedEgressHosts`. Listing a host there also makes it reachable by Claude's commands.

**Item 4: charts and diagrams.** Those that Claude draws became able to fetch libraries, maps, and fonts from five places: cdnjs, jsDelivr, unpkg, esm.sh, and Google Fonts. *Control:* this works only if `allowedEgressHosts` is `*` or lists those sites, so a list that omits them leaves it off.